Seeing `{"issuer": "cma", "subject": "server"}` in a request to your assertion callback means that the session was created with the server API key of a self-hosted Claude Managed Agents server. A session created by a single sign-on caller looks different, with that caller's `issuer_url` as the issuer and the caller's own subject, as in this example:

```json
{
  "issuer": "https://login.example.com/oauth2/default",
  "subject": "00u1a2b3c4d5e6f7g8h9"
}
```

Both forms arrive in the `principal` field of the `POST` body that the `oauth_exchange` supplier sends while getting a short-lived token for your model gateway.